**Q: Different endpoints in my Zoom-backed Express app need different permissions, and one needs two at once. How do I wire that up?**

Apply the check route by route. The Authorization Patterns reference in the Zoom plugin for Claude defines `requireScopes`, an example middleware that rejects tokens lacking the listed scopes (named OAuth permissions), and gives each Express route its own array. `GET /api/meetings/:id` uses `requireScopes(['meeting:read'])`, while `POST /api/users/:id/meetings` requires multiple scopes with `requireScopes(['user:read', 'meeting:write'])`.

```javascript
app.get('/api/meetings/:id',
  requireScopes(['meeting:read']),
  async (req, res) => {
    const meeting = await getMeeting(req.params.id, req.headers.authorization);
    res.json(meeting);
  }
);

app.post('/api/users/:id/meetings',
  requireScopes(['user:read', 'meeting:write']),
  async (req, res) => {
    const meeting = await createMeeting(req.params.id, req.body, req.headers.authorization);
    res.json(meeting);
  }
);
```

The POST route's handler runs only when the token has both scopes.